**Q: Node.js CLI, plugin already in the official marketplace. Snippet to get Claude Code to suggest it?**

Check the `CLAUDECODE` environment variable and write the hint tag to stderr with a trailing newline:

```javascript
if (process.env.CLAUDECODE) {
  process.stderr.write(
    '<claude-code-hint v="1" type="plugin" value="example-cli@claude-plugins-official" />\n',
  )
}
```

Swap `example-cli` for your plugin's name in the official marketplace. Claude Code sets `CLAUDECODE=1` in the commands it runs through its Bash and PowerShell tools, removes the tag line before the model reads the output, and shows the user a one-time install prompt in qualifying interactive terminal sessions. The tag must sit on its own line. IDE extensions set `CLAUDECODE` in their integrated terminals too, so the tag also prints for people running the CLI there themselves.